Whether members may run Cowork sessions in remote environments hosted by Anthropic depends on an organization-level setting for running Cowork in the cloud. Changes to this setting are visible in the Claude Compliance API activity feed. Granting the ability is logged under `org_cowork_remote_enabled`, and withdrawing it is logged under `org_cowork_remote_disabled`.

```http
GET /v1/compliance/activities?activity_types[]=org_cowork_remote_disabled
```